Work that continues after the user leaves the computer, and that can be steered at any point even from a phone, is what Anthropic describes for its redesigned projects in Claude Code. The user's part is to say what needs doing. Five steps then fall to Claude: scoping the request, delegating the work, coordinating the threads that run in parallel, reviewing what they produce and putting the finished result together. Anthropic launched this project design as a beta on September 17, 2026.